**Q: What will our users actually see in Auto mode after February 16, 2027? We run Claude Desktop through a gateway.**

It depends on whether your model provider's verdicts reach the session. A verdict is the provider's decision on whether a given action is safe to run. Once Claude Code's built-in safety check ends on February 16, 2027, Auto mode in Claude Desktop on an LLM gateway relies on the provider's review. Sessions that receive those verdicts carry on as they did before. When an action needs a review and none arrives, it either waits for the user to approve it or doesn't run at all.